Scheduling twelve nurses across a holiday week gives Olu a headache: some cannot work nights, two must not share a shift, and everyone needs rest days. He has used Claude for quick rewording of emails and got replies almost at once, so he doubts that such a fast tool can handle a puzzle with this many constraints.

Claude has a capability for this called Thinking. Claude can respond near-instantly, or it can take time to reason first, and Thinking is the name for that second way of working. When a problem calls for careful analysis, Claude can work through it step by step before it answers. Olu's email rewording suits a near-instant reply. His rota is the kind of complex problem where Thinking helps, because Claude can reason through the constraints before it proposes a schedule.